Skill metadata consists of the `name` and `description` of an Agent Skill on Claude Platform, and it is the only part of each Skill that is pre-loaded at startup. Claude uses these two fields when determining whether to trigger the Skill for the current task, which makes them particularly critical. Authors should check that the fields clearly describe two things: what the Skill does and when it should be used.